The project attachments endpoint of the Claude Compliance API shows what a project holds now, which settles a project-document-not-found 404:

```text
GET /v1/compliance/apps/projects/{project_id}/attachments
```

A text project document (`claude_proj_doc_...`) that is absent from this list was deleted. If metadata is all you need, look up its `claude_project_document_uploaded` activity record. That record gives the uploader, the time of upload, and the project, but it omits the document's name.